Measure and decide, or freeze and replay: these approaches remain when a change to a Claude conversation cannot be made by appending alone and preserved thinking is in use. A developer either measures what the change does and makes a choice, or holds the content fixed and resends it. They apply wherever the relevant beta is unavailable, namely `compact-2026-09-04` for on-demand compaction or `inline-tools-2026-09-15` for defining a tool inside a message.